The infringement-triage skill in the ip-legal plugin of Anthropic's claude-for-legal repository compares its two possible errors to doors. Under-calling a conflict is a one-way door: a cease-and-desist is not sent and a mark goes generic in the market, a claim is not chased and the statute of limitations runs, or a copied copyrighted work is kept on the site. Over-calling is a two-way door, since the attorney can narrow it. Claude is told: "Stay on the two-way door side."